After setting data residency controls on Claude Platform, an organization can check how its usage was routed geographically. Claude Console organizations on the legacy Usage and Cost API do this at `/v1/organizations/usage_report/messages`, where usage falls under `global`, `us` or `not_available`. The dimension is named `inference_geo`. The first line groups by it, and the second filters on one value through the plural parameter `inference_geos[]`:

```text
group_by[]=inference_geo
inference_geos[]=us
```

Models released before February 2026 report `not_available`. Build new integrations on the Usage and Cost Analytics API, which is in beta.